**The halt text for skipped computer actions**

The halt text is the message "Not executed: an earlier computer action in this turn failed." It applies to Claude Platform's computer use toolset (`computer_toolset_20260801`) when one action fails in a batch, meaning several actions returned in one turn. Each remaining action is left unrun but still receives its own `tool_result`, with the halt text as `content` and `is_error: true`.

```json
{
  "type": "tool_result",
  "tool_use_id": "toolu_01Sb4g7TkY9wLu3pX6zM8eQc",
  "toolset_name": "computer",
  "content": "Not executed: an earlier computer action in this turn failed.",
  "is_error": true
}
```